LOAD-CLAIMS, the onboarding guide of the anthropics/healthcare fraud-detection skill, treats a data warehouse or lake as a SQL endpoint. Claude asks which one it is (Snowflake, Databricks, Redshift or BigQuery) and requests a read role. Parquet on S3 or GCS is sampled with DuckDB, and CSV extracts are described with it:

```
duckdb -c "SELECT * FROM read_parquet('s3://…/*.parquet') LIMIT 100"
duckdb -c "DESCRIBE SELECT * FROM read_csv_auto('<glob>')"
```